**Beta headers on the Claude API**

Beta headers give a request access to experimental features and new model capabilities before those become part of the standard Claude API. One example is `message-threads-2026-08-12`. It is the header required for message threads, a beta feature that keeps a Messages API conversation on the server for a short time, so later turns send only the new messages instead of the full history.